A monitoring dashboard that lists sessions, retrieves the one a user clicks, and then streams its events creates nothing new. Every request in that flow is measured against 1,200 per minute for the organization, not the 300 per minute set for creation. Claude Managed Agents, in beta on Claude Platform, groups these operations under the name read endpoints. The dashboard's owner should also account for spend limits and usage-tier rate limits, which apply at the organization level.